**Q: Before I write any code to pull Zoom recordings, what has to be set up already?**

The Recording & Transcription guide in the partner-built Zoom plugin, part of Anthropic's knowledge-work-plugins repository, lists three prerequisites.

Cloud recording must be enabled on the Zoom account, since the guide deals with cloud recordings. The app needs the `recording:read` scope. It also needs a webhook endpoint for the `recording.completed` event, which in the guide's flow fires after the meeting ends and the cloud recording has processed.

The guide's samples implement that endpoint as an `app.post('/webhook', ...)` route that checks for `recording.completed` and then downloads the recording files.